**Comparison: Section 5.5 and Section 6 of the NIH/FDA clinical trial protocol template**

Section 5.5 and Section 6 sit next to each other in the protocol template included with the Clinical Trial Protocol skill in Anthropic's anthropics/healthcare GitHub repository. The first concerns the people in a trial, and the second concerns the products given to or used in them.

| | Section 5.5 | Section 6 |
|---|---|---|
| Title | Strategies for Recruitment and Retention | Study Intervention |
| Subject | General strategies for recruiting and retaining participants | The intervention tested for safety and effectiveness, plus any control product |
| Where the text goes | Under the heading, with an optional reference to a separate detailed plan in the manual of procedures (MOP); site-specific plans could go in a site-specific standard operating procedure (SOP) | Only under subheadings; nothing is entered directly beneath Section 6 or Section 6.1, "Study Intervention(s) Administration" |
| Policy or law named | NIH Policy on Inclusion of Women and Minorities as Participants in Research Involving Human Subjects | Federal Food, Drug, and Cosmetic Act |

The NIH policy matters in Section 5.5 because the template asks for specific strategies to recruit and retain historically under-represented populations, so that the trial conforms with the policy and meets its target sample size. Writers include the number of women and minorities they expect to recruit, or they justify the rare case in which women and/or minorities will not be recruited.

The Act appears in the definition of a study intervention in Section 6. An intervention may be a drug (biological products included), an imaging intervention, or a device subject to regulation under the Act, intended for administration to or use in humans. Approval by the Food and Drug Administration (FDA) is not a condition, since both approved and not-yet-approved products fit the definition.